An `index.lock` error stops every commit that Omar asks Claude to make. He works in a monorepo and habitually changes into `packages/web` inside his second working copy before typing `claude`. The sandbox is enabled.

The starting folder is the cause. That second copy is a git worktree, a separate working directory with its own files and branch, and git commands run there write to the main repository's shared `.git` directory. With the Claude Code sandbox enabled, commands such as `git commit` work in a session at the worktree's root. By default they fail with an `index.lock` error when `claude` was run in a subdirectory of the worktree.

Omar should start the session from the worktree's top folder. The `--worktree` flag already starts sessions at the root:

```bash
claude --worktree web-fix
```